Effort, set in the Messages API with `output_config.effort`, has levels whose meaning varies by model: a given level doesn't produce the same amount of thinking everywhere. When tuning an application for Claude Opus 5.6, begin at `medium` and then try several levels. Compare them on your own tasks, looking at quality, cost, and latency.